Four primary requirements share one row of the decision matrix in the Zoom plugin's "APIs vs MCP Routing" guide: AI interaction, dynamic tool discovery, AI Companion workflows and external AI interoperability. On that row, the guide notes that an agent picks its tools according to context through MCP (Model Context Protocol). The route that the partner-built Zoom plugin for Claude assigns to these requirements is the `zoom-mcp` skill.